The head of a law office's support staff keeps an internal guide full of bookmarked addresses for admin pages in Claude. She hears that the admin area has been reorganized and worries that she must rebuild the bookmarks, redo the configuration, and recheck who is allowed to do what.

Anthropic's changelog entry of Dec 10, 2026 addresses this concern. Describing the new Organization settings menu in Claude, which was rolling out on Team and Enterprise plans, it states: "Your settings, permissions, and links stay the same."

According to Anthropic, then, her bookmarked links, the office's configuration, and its permissions carry over unchanged. The changes are to layout and labels. Her guide's wording needs an update where it describes the menu: Billing and Usage now sit in a Spend section, History is now Billing history, and Back to app is at the bottom of the menu.